ONCALL.md, the policy template in Anthropic's On-Call Kit, says how new services are covered for alerting. They get conservative starter rules before launch. Claude proposes those rules by analogy to the closest existing service, and a human installs them. The policy rules out a monitoring routine as the way to cover a new service. Its stated reason is a preference for dependability over cleverness: "Coarse rules that cannot die silently beat clever monitoring that can."